An email that goes out after the user said no is the risk when a Python or C# agent denies a `send_email` call from the loop of the Claude SDK tool runner (beta). Supplying the assistant message and a `tool_result` for each call yourself does not stop the function in those two SDKs, and Go has no such mechanism at all. The mechanism is the take-over. For Python, C# and Go, check approval inside the tool function and return a "user declined" result there.